**Q: I always read `rejected` as "the application failed the first time." Does it mean anything else for EFS, and how should we serve that customer?**

It's broader than that. On a user profile, a `programs.efs.status` of `rejected` (`Programs.Efs.Status` in C# and Go) means Enterprise Frontier Safeguards (EFS) was either declined or withdrawn for that customer. You read it by retrieving the profile with `GET /v1/user_profiles/{id}`, and the Claude Console shows **Rejected**.

In both cases the handling is the same: treat them as a customer without EFS. Don't build a retry that marks the user profile as eligible again, because a repeated mark doesn't change a `rejected` status.